**Turned off, then removed, then active again**

Consider a Slack channel where Claude was switched off in the channel's own settings, inside a workspace where Claude is on. Deleting the channel from Claude Tag also deletes that off setting, so Claude replies the next time someone mentions it. Had the workspace value been off, Claude would have stayed off. The deciding factor is the inherited on/off value, which removal never changes. This holds for removals made with the Claude Tag API, a beta that only Claude Enterprise organizations can use.